An agency opens a new Anthropic workspace for each client project. Every time, the administrator has to remember to switch on Claude API access for the shared build pipeline there, and she sometimes forgets.

A federation rule, which lets the pipeline exchange its identity token for an Anthropic access token, has a parameter for this. When she creates the rule with the beta endpoint `POST /v1/organizations/federation_rules`, she sets:

```json
"applies_to_all_workspaces": true
```

The rule is then enabled for every workspace in the organization, including workspaces created later, and `workspace_id` is no longer required in the request. While the flag is true, `workspace_ids` is ignored at token exchange time, even if the returned list is non-empty, so that list does not limit access. Each minted token is still scoped to one workspace, and the target service account must be a member of it.